Writing an onboarding note for new analysts, a software engineer at a small biotech company wants to record the exact names of the tools that a gene analysis plugin provides, so that colleagues recognize them when they see them. The plugin is Enrichr MCP Server, a Model Context Protocol (MCP) server made by Tianqi Tang that provides gene set enrichment analysis using the Enrichr API.

Its listing in the Claude marketplace has a "Tools" heading with two entries:

```
enrichr_analysis
suggest_libraries
```

She copies both names as written, in lowercase with an underscore: `enrichr_analysis` and `suggest_libraries`. Her note states that these are the two tools named on the marketplace listing for Enrichr MCP Server, and adds that the server supports all available gene set libraries from Enrichr.